**Worked example: a sale process with Claude for Financial Services**

Suppose a banking team is advising on the sale of a company and has installed the investment-banking and financial-analysis plugins from Anthropic's Claude for Financial Services repository. Skills with a slash command can be triggered explicitly, and Claude draws on skills automatically when they are relevant.

For the pitch, the team types `/ppt-template`, the command of ppt-template-creator in financial-analysis, to create a reusable PPT template skill. It uses `/one-pager` (the strip-profile skill) for one-page company profiles in the pitch book. The pitch-deck skill, which has no command, populates the deck template with data.

Marketing materials follow. The teaser skill (`/teaser`) drafts an anonymous one-page company teaser, and cim-builder (`/cim`) drafts the Confidential Information Memorandum (CIM). Data packs built from CIMs and filings come from datapack-builder, another skill without a command.

Execution relies on four more investment-banking skills. With `/buyer-list`, the buyer-list skill assembles the strategic and financial buyer universe. Bid instructions and process correspondence come from process-letter through `/process-letter`. The merger-model skill (`/merger-model`) runs accretion/dilution M&A analysis, and deal-tracker (`/deal-tracker`) follows live deals, milestones and action items.

When numbers change, deck-refresh re-links and refreshes embedded charts and tables across the deck, and ib-check-deck runs QC on the presentation for errors and consistency. Both belong to financial-analysis, and neither has a slash command. The team remains responsible for verifying the outputs, none of which is investment, legal, tax or accounting advice.